**I'm setting up a self-hosted sandbox environment on the Claude platform. Do I have to write my own code that polls for work and acknowledges it?**

You don't need to. The pre-built environment worker provided in the SDKs and CLI calls those endpoints automatically. In the beta Environments API, Poll for Work and Acknowledge Work exist to orchestrate sessions with self-hosted sandbox environments:

```
GET  /v1/environments/{environment_id}/work/poll            # Poll for Work
POST /v1/environments/{environment_id}/work/{work_id}/ack   # Acknowledge Work
```

Anthropic documents the two endpoints as a reference, and developers are not required to invoke either one directly.